Nkechi sells booth space for a virtual trade fair. Companies sign up, change their details and sometimes withdraw, and she also needs to see the sponsorship levels on offer. She asks a developer to sync all of this with Zoom Events from her sales database.

The relevant permissions appear in the Exhibitors table of the granular OAuth scopes reference in the Zoom plugin for Claude (anthropics/knowledge-work-plugins), where each endpoint has a granular scope, or permission string. Creating an exhibitor uses `zoom_events:write:exhibitor`, getting one uses `zoom_events:read:exhibitor`, and listing them uses `zoom_events:read:list_exhibitors`. Updating an exhibitor for an event uses `zoom_events:update:exhibitor`, and deleting one uses `zoom_events:delete:exhibitor`. Sponsor tiers have their own scope, `zoom_events:read:list_sponsor_tiers`.

All six come with an `:admin` variant, for instance `zoom_events:read:list_sponsor_tiers:admin`.